**Q: How do I change how hard Claude thinks in Claude Code, and why did `max` not stick?**

Use `/effort`, which sets the effort level, meaning how much reasoning the model applies. It accepts levels from `low` to `xhigh`, plus `max` and `auto`. To print the current level, pass `status`:

```
/effort xhigh
/effort status
```

`max` didn't carry over because it is session-only, so you have to set it again in each new session. For scripts, `/effort` also works in non-interactive mode (`-p`) on Claude Code v2.1.205 or later. The complete syntax is `/effort [level|auto|status|ultracode [on|off]]`.